The installation settings endpoints and the shares endpoint of Anthropic's organization Plugins API serve different kinds of Plugin. List Plugin Installation Settings, Set Plugin Installation Setting and Remove Plugin Installation Setting apply to organization-owned Plugins; an installation setting says which members a Plugin is for. List Plugin Shares applies to member-owned Plugins and returns the shares their owners have given.

```
GET    /v1/organizations/plugins/{plugin_id}/installation_settings
POST   /v1/organizations/plugins/{plugin_id}/installation_settings/{target}
DELETE /v1/organizations/plugins/{plugin_id}/installation_settings/{target}
GET    /v1/organizations/plugins/{plugin_id}/shares
```